**A slow data import that currently goes through the shell**

An agent falls silent whenever Claude starts a long import with the bash tool. Deferring that call's output isn't possible, since bash is an Anthropic-schema client tool, as are text editor, memory and computer use. The remedy is a custom tool for the slow command:

```json
{
  "name": "run_import",
  "description": "Import one dataset. A run takes minutes.",
  "input_schema": {
    "type": "object",
    "properties": { "dataset": { "type": "string" } },
    "required": ["dataset"]
  }
}
```

With this definition in `tools` beside the wait tool, and on a model that supports the feature, the Claude API treats `run_import` as eligible for async tools.